**Turn off caching alone and read three numbers**

Take a sped-up Claude API workload, disable caching while leaving its other changes in place, and run the eval. The wait in seconds, the quality and the cost per task may each shift. Repeat for every other retained change, and the shifts may sum to something different from the overall improvement, since one change affects what another delivers. In a measured latency search, that set of three movements for a single removed change is called the change's share.